**Should my result reader mirror the request key?**

*Inherited a helper for Claude Message Batches in PHP. It builds requests with `'custom_id'`, so for symmetry I started writing `$entry->custom_id` in the results loop. Does the property follow whichever spelling was sent?*

No, the result side has one name. The Claude PHP SDK accepts either `customID` or `custom_id` as the key when you build a request, but the property on a result entry is `customID` in both cases.

```php
$batch = $client->messages->batches->create(requests: [
    ['custom_id' => 'req-1', 'params' => [...]],
]);
// after processingStatus === 'ended'
foreach ($client->messages->batches->resultsStream($batch->id) as $entry) {
    echo $entry->customID, "\n";
}
```

The helper's request key can stay. If you prefer symmetry, rename it to `customID`, and take care not to type `customId`, which goes out as written and leaves the request without a `custom_id`.